**A teammate insists that we pay for Claude Fable 5.1's thinking tokens even on turns we send to Claude Fable 5. True?**

False. Claude Fable 5, like Claude Opus 5, cannot read `thinking` blocks produced by Claude Fable 5.1, so the Claude API leaves those blocks out of that call and does not bill the dropped tokens. What you lose is the reasoning, for that one request: the older model answers without it. The request itself succeeds. As of 2026-09-03 this downgrade was not a 400 with `prefix_mismatch_behavior` (the setting for how edited history is handled) at either `"error"` or `"drop_block"`. The API never edits your `messages` array, so the Claude Fable 5.1 blocks remain in your stored history.